**Questions and answers: the evidence behind three Keyword Research Skills**

Keyword Research Skills is a plugin for Claude made by Automations.app. These answers follow the skill descriptions in its Claude marketplace listing.

*What does `keyword-intent` use to classify a keyword?*
It uses three things: SERP evidence, mixed-intent flags and page-format recommendations. A SERP is a search engine results page.

*At what point in a project is that skill meant to be used?*
Automations.app places it ahead of two decisions, choosing a landing page and briefing content.

*How does `content-gap-analysis` locate a gap?*
It looks for credible gaps in two inputs, the rankings of competitors and first-party coverage.

*Does it treat every uncovered topic as something to write?*
No. Its stated use is to tell apart two groups: related topics where pages are missing, and topics worth ignoring.

*Which skill helps when the numbers come from differently defined measures?*
That is the role of `keyword-metrics-methodology`. It reconciles keyword volume, CPC (cost per click), difficulty, first-party performance and forecast methodology, and it does not mix definitions that are incompatible.

*Do any of these three skills share a type of input?*
Two of them refer to first-party material. Coverage is the first-party input for `content-gap-analysis`, while performance is the first-party measure that `keyword-metrics-methodology` reconciles with the other four items.